**I'm new to Cowork and have the GitHub link for the finance plugins, but I have no idea where to paste it. Can someone walk me through it?**

You add the repository as a marketplace, which is how Cowork lists plugins from it. The steps are:

1. Open the Claude Desktop app and choose the Cowork tab in the mode selector.
2. In the left sidebar, select "Customize", then "Browse plugins".
3. Select "Personal" and click the "+" button.
4. Choose "Add marketplace from GitHub" and enter this URL:

```
https://github.com/anthropics/financial-services
```

The available financial services plugins then show up in your marketplace. When you start installing them, begin with the financial analysis core plugin.